Reviewing a pull request for a C# hotel-laundry scheduling agent, a senior engineer sees a policy object created with no arguments and asks whether something was forgotten:

```csharp
new BetaManagedAgentsAlwaysAllowPolicy()
```

The line is correct for C# SDK v13 (API version `2026-10-21`). In v12 the class had one required property, a `Type` whose enum had a single member. Version 13 removes such enums and lets the constructor fill in the value. A class that ends up with no required property is therefore built with an empty constructor call.

To check the rest of the pull request, the reviewer can concentrate on `Anthropic.Models.Beta`. Nearly all the removed enums belonged to `Type` properties of classes in `Agents`, `DeploymentRuns`, `Deployments`, `Dreams`, `Environments`, `MemoryStores`, `Sessions`, `UserProfiles`, and `Vaults`.